**A sandboxed write still fails after the path was allowed**

When a sandboxed command in Claude Code on Linux or WSL2 can't write to a location you already listed as writable, check whether that location exists. On those platforms a listed path that hasn't been created gains no write access, and creating it beforehand is the fix. If the target is instead a file at one of the sandbox's protected paths, make the change by hand. The list involved is `sandbox.filesystem.allowWrite`.